LinkSquares, a Claude marketplace plugin whose users can search their contract repository from Claude, includes three search and document tools: `search_documents_public`, `search_results_public`, and `get_full_document_text`. The plugin also has two tools named for file uploads, `list_uploaded_files` and `render_file_upload_widget`. All five are part of the 14 tools shown on the plugin's listing.